Amara runs infrastructure for a shipping company that uses Claude Platform on AWS. She holds AWS credentials with a session token, and the command a coworker sent her for viewing agents uses an API key and the `api.anthropic.com` address.

On Claude Platform on AWS, the List Agents call of the Managed Agents beta (`GET /v1/agents`) goes to a regional AWS host. The request is signed with AWS SigV4, which curl handles through `--aws-sigv4` and `--user`, and it carries a session token header and a workspace ID header:

```bash
curl https://aws-external-anthropic.$AWS_REGION.api.aws/v1/agents \
    -H 'anthropic-version: 2026-10-21' \
    -H 'anthropic-beta: managed-agents-2026-04-01' \
    --aws-sigv4 "aws:amz:$AWS_REGION:aws-external-anthropic" \
    --user "$AWS_ACCESS_KEY_ID:$AWS_SECRET_ACCESS_KEY" \
    -H "x-amz-security-token: $AWS_SESSION_TOKEN" \
    -H "anthropic-workspace-id: $ANTHROPIC_AWS_WORKSPACE_ID"
```

Amara sets five environment variables first: `AWS_REGION`, `AWS_ACCESS_KEY_ID`, `AWS_SECRET_ACCESS_KEY`, `AWS_SESSION_TOKEN` and `ANTHROPIC_AWS_WORKSPACE_ID`. The region appears twice, in the host name and in the signing string.